**Where to read whether the provider reviewed an Auto mode action**

After testing the provider's Auto mode review through a gateway in Claude Desktop, export the evidence right away: choose **Help > Troubleshooting > Generate Diagnostic Report**, then **Export to file**, which saves a `.zip`. Entries from other sessions on the same device share the log, which is why the UTC time recorded before the test matters; skip anything with an earlier `timestamp`. The relevant entries sit in `cli-diagnostics-log.txt` and have the `event` value `cli_api_auto_mode_server_check`.